**Q: We set `GIT_SSL_NO_VERIFY` on our Claude Code self-hosted runner, but the `checkout` hook doesn't seem to see it. Isn't it passed through?**

Not under Anthropic-managed git. The release notes for Claude Code 2.1.359 (January 5, 2027) recorded a breaking change for the self-hosted runner that had been in effect since 2.1.283: under Anthropic-managed git, `GIT_SSL_NO_VERIFY` isn't passed on to `checkout` and `post-session` hooks. Your `post-session` hook is affected in the same way as `checkout`.

For the Anthropic-managed git address, set `GIT_SSL_CAINFO` instead. Because the change dates back to 2.1.283, a runner on a version earlier than 2.1.359 can already show this behavior.